**Checklist of 400s on List chats?**

*Writing request validation for a Compliance API client (Claude Enterprise). Which sort, cursor and user-filter combinations should it block?*

Block these three, since each draws a 400 error from `GET /v1/compliance/apps/chats`:

1. An organization-wide `after_id` cursor reused under a different sort. Cursors are opaque and bound to the sort key, so one issued under `order_by=created_at` is rejected under `order_by=updated_at`, and the reverse.
2. `order_by=updated_at` sent alongside `user_ids[]`. User-filtered queries always sort by `created_at`.
3. `user_ids[]` combined with any `updated_at.*` bound. This pairing is deprecated and is rejected with 400 after September 22, 2026.

If someone needs particular users' chats by update time, run the organization-wide `order_by=updated_at` listing without `user_ids[]` and pick those users' chats from the results.